Vercel CDN and Vercel Firewall are the two services that Vercel's Claude Marketplace listing associates with deployed apps. The listing says that, when deployed, every app is milliseconds away from the user with Vercel CDN, Vercel's content delivery network. It also says that Vercel Firewall secures every deployed app automatically.